**Q: I heard Claude Code got some way to avoid sitting idle while an MCP server does slow work. What is it called, and when did it arrive?**

The feature is called MCP tasks, and Anthropic announced it for Claude Code on Nov 6, 2026, as a public beta. Its purpose is to let Claude Code keep working while an MCP server runs a long job. The mechanism depends on the server: when it runs a tool call as a task, that call goes to the background, and Claude receives the result once the job finishes. At the announcement, the beta covered the Claude Code terminal.